The OAuth app behind sign-up from your connector (the app that your live server uses, not your test app) affects connector reviews when you edit it. If the edit starts a review of the app, an open connector review request is canceled. Each connector in that request goes back to one of two statuses: **Test link only** or **Not approved**. Sign-up from your connector is the feature that shows **Continue with Claude** to people adding your connector, and it is part of Signing in with Claude, which is in beta.